The `user.define_outcome` event in Claude Managed Agents (beta) sets the target result and rubric for a session, and it also starts the work. The agent begins immediately when the event is received, and no additional user message event is required. This Python call, with `RUBRIC` as a markdown string of criteria, is sufficient for an existing session:

```python
client.beta.sessions.events.send(
    session_id=session.id,
    events=[
        {
            "type": "user.define_outcome",
            "description": "Build a DCF model for Costco in .xlsx",
            "rubric": {"type": "text", "content": RUBRIC},
        }
    ],
)
```